**I've just been made an admin for our Claude Enterprise rollout. Is everything in one admin panel, or am I going to be jumping between tools?**

Expect to work in three places. Organization settings in Claude Enterprise hold most of the controls, such as groups, roles and spend. Your company's identity provider (IdP), for example Okta or Microsoft Entra ID, holds group definitions and membership. Claude Console holds API keys and developer access and runs as a separate organization.

There is also a fourth place, Claude Code's managed settings, but that one belongs to your organization's platform lead. Learning early which of these holds what will save you from searching for a setting in the wrong tool.